With no logging configuration, the Anthropic TypeScript SDK prints warnings and errors, which corresponds to its default level, `'warn'`. For more detail, move one step up to add info messages with `'info'`, or take the most verbose setting, `'debug'`, which adds debug messages too. For less output, keep only errors by choosing `'error'`. Silencing log messages takes the least verbose of the five values, `'off'`. Each name is a valid value for the `logLevel` client option.